Cost is what rules out exhaustive testing when speeding up a Claude API workload. Crossing caching, model, effort, thinking and every other latency lever (a change that can shorten the wait) with one another would require more runs than a real eval can pay for. The affordable alternative breaks the comparison into steps taken in a fixed order and repeats them separately for each workload. That staged method is known as the measured search.